**Q: Presumably Jamf sold Claude to its employees as an efficiency boost?**

A: It avoided that pitch on purpose. Jamf's internal campaign for its Claude Enterprise rollout is called "Work on What Matters," and Anthropic's case study says it focused on what employees could reclaim rather than what they could optimize. Melissa Dunham, Senior Director of Information Technology at Jamf, explained the wording: "We deliberately avoid words like 'efficiency' and 'optimize,' which feel corporate and cold, in favor of language like 'focus on what only you can do' and 'reclaim your time.'"